**Q: New to this. The MCP Inspector marks my Server Card's extension entry "Untrusted". What could cause that?**

The badge comes with its reason. In the web client's **Extensions info** list (Inspector 2.21.0 and later), an `extensionsInfo` entry on the remotes of a Server Card, the JSON document describing a remote MCP server, is **Untrusted** for one of five reasons:

- "Card fetched over HTTP"
- "Card hosted on another origin"
- "Redirected from another origin"
- "Inline catalog entry"
- "Remote URL has unfilled variables"

An untrusted entry stays visible for information, and the Inspector never uses it. To be **Trusted**, the card must come over HTTPS from the remote URL's own origin with no cross-origin redirect.